A reseller of an engineering knowledge tool built on the Claude API is drafting a new tier for large accounts. The product owner has heard of an Anthropic safeguards offering for enterprises and asks whether the company can pass it along to its own customers, and who would agree to the terms.

The offering is Enterprise Frontier Safeguards (EFS). An organization that uses Claude can offer EFS to its end customers, the customers who use Claude through its product or platform. The organization accepts the EFS terms to do so, which here means the reseller.

Offering EFS is one of the paths in Anthropic's guidance on user profiles, which let Anthropic tell each end customer's traffic apart through an opaque ID sent on every request made for them. The product owner adds accepting the EFS terms to the tier's launch plan.